Someone building a long-running agent may prefer not to operate the loop, sandbox and scheduling at all. The anthropics/cwc-long-running-agents repository, which otherwise supplies hooks and a subagent for assembling a custom harness, lists an option for that case in which Anthropic hosts all three. Its README files this under "Hosted runtime" and points to Claude Managed Agents.